**Stuck on both sides here: my Claude model doesn't allow prefilling, and I can't confirm it offers structured outputs either. Is anything left for controlling the format?**

Yes, system prompt instructions. Prefilling (writing the beginning of the `Assistant` turn so Claude continues it) isn't supported on Claude 4.6 and later models or on Claude Mythos Preview, and it has two replacements. Structured outputs carries a condition, since it's an option only on models that support it. The second replacement is to state the format in the system prompt, for example:

```text
Respond only with a <ticket> XML element containing <title> and <owner>.
Begin directly with <ticket>, with no introduction.
```

If your model turns out to support structured outputs and you need JSON that follows a schema, use that feature, unless you need more flexibility than a schema gives.